**A shortcut that skips EFS changes**

A sync job that refreshes only recently modified user profiles can miss Enterprise Frontier Safeguards (EFS) status changes on Claude Platform. The cause is that a status change in `programs.efs` sometimes leaves the profile's modification field untouched, so the job passes over a customer whose status moved. That field, which can't show a platform which customers to check again, is `updated_at` (`updatedAt` in Java and PHP, `UpdatedAt` in C# and Go).